**Mostly leave the Helm release alone when rerunning tunnel setup**

To rerun setup for a Claude Enterprise MCP tunnel on Helm, the release normally stays where it is. Repeat an upgrade that failed with the identical `helm upgrade`, and apply the change in other cases. The exception is a first install that failed, visible as a lone failed revision 1 in `helm history mcp-tunnel -n mcp-tunnel`. Remove that release before installing the chart again, using a command that preserves the `mcp-tunnel` Secret (use your own install name if different):

```bash
helm uninstall mcp-tunnel -n mcp-tunnel
```